"Matter-specific overrides" is a section of the `matter.md` template in the matter-workspace skill of Anthropic's ai-governance-legal plugin (claude-for-legal repository). It records "Any deviation from the practice-level playbook that applies to this matter and only this matter." The template offers three sample entries, where LoL stands for limitation of liability:

```markdown
- [e.g., "LoL cap: client requires 24 months, not house standard 12."]
- [e.g., "Tone: relationship-preserving — counterparty is a strategic partner."]
- [e.g., "Governing law: must be English law, not Delaware."]
```